A file named `contract-review-redline-2026-05-01.docx` is the reported export at the end of a sample contract review. It is a redline, meaning a DOCX in which the suggested changes appear as tracked changes, and its name carries a date after the fixed prefix. Just before that note, the review states that it is not legal advice and that an attorney should be consulted for binding decisions. Both elements close the worked SaaS agreement example for the contract-review skill in Anthropic's Small Business plugin.